**Q: How do I get Claude Desktop to leave out the beta value `per-turn-control-2026-07-01`? I expected a dedicated key for it and can't find one.**

It is handled by the tool search setting. Claude Desktop v19.28495.1 (2026-12-15) changed the managed setting `toolSearchEnabled` so that `false` also leaves out the beta value `per-turn-control-2026-07-01`. The name of the setting mentions only tool search, which makes this effect easy to miss. The change was stated for the explicit value `false`, so set `toolSearchEnabled` to `false` instead of leaving it unset. The notes for that release also covered 19.28495.0, which some computers received first.